**Briefing: the MongoDB plugin for Claude**

The Claude plugin marketplace on claude.com carries an entry titled MongoDB, at https://claude.com/marketplace/plugins/mongodb. Its description opens with the words "Official Claude plugin for MongoDB (MCP Server + Skills)." That line makes two points. The listing calls the plugin official, and it names two components delivered together in one plugin: an MCP Server (MCP stands for Model Context Protocol) and Skills.

The rest of the description states what the plugin is for. Seven uses are named, in this order:

1. Connecting to databases
2. Exploring data
3. Managing collections
4. Optimizing queries
5. Generating reliable code
6. Implementing best practices
7. Developing advanced features

After the seventh item the description adds "and more," so the listing does not present these seven as a complete inventory.

Read as a group, the first four uses concern the database and its contents: the connection, the data, the collections and the queries. The last three concern development work: code, best practices and advanced features. This grouping is a reading aid, since the listing gives all seven in a single sentence.

The word "official" and the adjectives "reliable" and "advanced" are the marketplace listing's own wording about the MongoDB plugin.